An appliance maker translates its product manuals in bulk, and the pipeline publishes whatever text comes back unless the output hit its length limit. The logic dates from Claude Haiku 3, and the team is switching to Claude Haiku 5.5.

Messages API responses report why generation ended in `stop_reason`. Code migrating from Claude Haiku 3.5 or Claude Haiku 3 to Claude Haiku 5.5 needs to handle two more values: `refusal` and `model_context_window_exceeded`. A check that looks only for `max_tokens` would send both straight to publishing.

This Python helper takes the `stop_reason` string and holds those results back:

```python
def needs_review(stop_reason):
    return stop_reason in (
        "max_tokens",
        "refusal",
        "model_context_window_exceeded",
    )
```

The `max_tokens` case deserves a second look as well: on Claude Haiku 5.5, thinking counts toward that limit, so a small value can stop a request before any text appears.